The WeTransfer plugin for Claude can email a transfer, meaning the files uploaded to WeTransfer, to one or more recipients. A title and a message can be added, and both are optional. WeTransfer sends the email on the user's behalf, and it goes out from the user's own account.